Leaving the permission policy off an agent toolset or an MCP toolset gives a platform-dependent result in the Claude Managed Agents beta. The general API defaults are `always_allow` for the agent toolset and `always_ask` for MCP toolsets. The platform that departs from them is Amazon Bedrock: both kinds of toolset are assigned `auto` (server-determined handling) there, with `always_ask` as the fallback wherever `auto` is unavailable.